The demand-received skill, part of the litigation-legal plugin in Anthropic's claude-for-legal repository, states its premise directly: inbound demand letters are "the bread and butter of an in-house litigation practice." According to the skill, only a small fraction of these letters need escalation, and most can be handled with a structured response or a holding letter. It names the failure mode as treating them all alike, and it responds by triaging each letter, cross-checking the portfolio, and producing options.